**Q: My `PreToolUse` hook allowed a tool call, yet the call was refused. I assumed that an allow from the hook was final. I don't pass a `canUseTool` callback.**

An allow from the hook does not settle every case. Version 0.3.323 of the Claude Agent SDK for TypeScript changed what happens when a tool's permission check fails with an error after a `PreToolUse` hook allowed the call. From that release, the call goes to `canUseTool`, the callback that answers permission requests. When there is no callback, the call is refused. That matches your setup if the permission check hit an error. Supplying a `canUseTool` callback gives your app the chance to decide such calls. The change concerned only checks that fail with an error after the hook's allow.